**`/chrome` or `/claude-in-chrome`: which one drives the browser?**

*I want Claude Code to open my page and check the console for errors. I typed `/chrome` and only got configuration. What am I missing?*

You want the other command. `/chrome` configures the settings for Claude in Chrome. The work itself is done by `/claude-in-chrome [task]`, a skill bundled with Claude Code that has Claude carry out a task in your browser through Claude in Chrome, such as testing a page, filling a form, or reading console logs:

```
/claude-in-chrome read the console logs on my page
```

The skill is available when Chrome integration is enabled for the session, for example by starting with `claude --chrome`, or when Claude Code can offer to install the extension.